**Q: I'm new to this. When I attach a file for Claude on Amazon Bedrock, how do I tell it that the file is a PDF?**

You state it in the `"format"` field. A PDF travels to Claude on Amazon Bedrock inside a `"document"` object, a content block in the user message, and for a PDF file that object's `"format"` is set to the string `"pdf"`. In Python:

```python
with open("./earth.pdf", "rb") as f:
    file_bytes = f.read()

{"document": {"format": "pdf", "name": "earth", "source": {"bytes": file_bytes}}}
```

The `"format"` field is required, along with `"name"` and `"source"`. Notice that the file type isn't part of the name: `"name"` holds the filename without its extension (`"earth"`), and `"format": "pdf"` is where the type appears.